# Timeline: from user profile to "Profile linked"

This sequence follows one end customer of a product built on the Claude API, and shows who acts at each stage.

**Stage 1, the platform.** A user profile exists for the customer, and its ID accompanies every request made for them. Anthropic uses the ID to distinguish this customer's traffic from the platform's own and from other customers', so a restriction or ban can apply to this profile alone.

**Stage 2, the platform.** The customer wants an Anthropic program that their organization is approved for to apply through the product. The backend creates an enrollment link with the Python SDK and gives it to them:

```python
import anthropic

client = anthropic.Anthropic()

action_url = client.user_profiles.action_urls.create(
    "uprof_011CZkZCu8hGbp5mYRQgUmz9",
    action={"type": "enroll_end_user"},
)
link = action_url.url
```

Certain cloud platforms also require the platform to link its cloud accounts.

**Stage 3, the customer.** The link leads to the Verification Portal at `portal.anthropic.com`, where organizations apply to programs. An admin or owner logs in with an Anthropic account, creating one if they have none for the Claude Console or claude.ai. The portal's session is separate from both. Someone in several organizations chooses which to link.

**Stage 4, the customer.** The portal shows the name of the platform's Anthropic organization and the profile's ID. The **Link your partner profile** card lists the platform, the profile ID, the customer's organization and the invitation's expiry. **Link profile** accepts, while **Skip for now** continues without linking.

**Stage 5, the portal.** **Profile linked** appears. The customer remains in the portal and can view and apply for the programs available to their organization.